**Questions and answers on testing Claude Code hooks with plugin-dev**

These answers concern the hook-development utility scripts of the plugin-dev toolkit, found in the anthropics/claude-plugins-official repository.

*In what order are the scripts used?*
The scripts' README describes a typical sequence of seven steps. An author writes the hook script, lints it with `hook-linter.sh`, and produces test input with `test-hook.sh --create-sample PreToolUse`. The hook is then tested with `test-hook.sh -v` and added to `hooks/hooks.json`. After that, `validate-hook-schema.sh` validates the configuration, and `claude --debug` is used to test in Claude Code.

*Why test before deploying?*
The README's stated reason is to avoid breaking user workflows. It suggests preparing separate inputs for safe operations, dangerous operations and edge cases.

*What does `test-hook.sh` do during a test?*
It prepares two environment variables, `CLAUDE_PROJECT_DIR` and `CLAUDE_PLUGIN_ROOT`. It times the execution, validates the JSON output, reports exit codes with their meanings, and captures environment file output. Verbose mode (`-v`) is the README's recommendation for debugging hook behavior.

*How often should `hooks.json` be validated?*
The advice is to validate it after any change.

*What does that validation cover?*
`validate-hook-schema.sh` makes seven checks: JSON syntax, required fields, hook event names, hook types (command or prompt), timeout values in valid ranges, hardcoded paths, and prompt hook event compatibility.

*What should an author look for in the linter's output?*
The README says to check it for security issues and best-practice issues.